**Two stages for self-managed conversation history**

Test first, then monitor: that sequence applies to applications that assemble the `messages` array themselves and are moving to Claude Fable 5.2. The goal is to find mid-conversation edits to `system`, `tools` or earlier messages, which invalidate later thinking blocks. In the test session, send the beta header `thinking-binding-controls-2026-08-01`, set `prefix_mismatch_behavior: "drop_block"`, and log `input_transformations`. Each `prefix_binding_mismatch` entry in that log needs a fix. Once traffic is live, keep watch on 400 errors or on the `input_transformations` entries.